**Where shell state lives: a stateless API and a stateful process**

Two statements about the Claude API bash tool (`bash_20250124`) seem to conflict at first. The API is stateless, yet a directory that Claude changes into with one command is still the working directory for the next. Both are true because they describe different components.

The bash tool is a client tool, which means that Claude names a command and something outside the API executes it. That something is the developer's application, which owns a bash session in the developer's own environment. No detail of that session travels between API requests. The application alone determines when the shell begins, how long it stays up and when it gets restarted.

Continuity comes from the process. The application starts one bash process and feeds it every command across all tool calls. Consider two inputs that arrive in separate calls:

```json
{"command": "cd reports && export REGION=north"}
```

```json
{"command": "pwd && echo $REGION"}
```

The second command reports the `reports` directory and the value `north` only because the same process ran both. Files behave likewise: one that an earlier command created is there for a later one.

The continuity ends at a restart. Claude can request one with this input:

```json
{"restart": true}
```

The application's job is then to kill the running shell, launch a replacement and return a `tool_result` block (the message content that reports a tool call's outcome) confirming that the restart happened. The replacement starts clean. Repeating the second command would no longer show `north`, the earlier working directory is lost, and any processes that were running in the old session are gone.